**Q: If `archived_at` comes back null from `anthropic_beta_environment`, that means the environment hasn't been archived, correct?**

Correct. In the Anthropic Terraform provider's `anthropic_beta_environment` data source, `archived_at` is a String holding the RFC 3339 timestamp of when the environment was archived, and it is null if the environment is not archived. Two other read-only attributes use the same RFC 3339 string format: `created_at` records when the environment was created, and `updated_at` records when it was last updated. A null check therefore tells you the archive status:

```hcl
data "anthropic_beta_environment" "example" {
  environment_id = var.environment_id
}

output "is_archived" {
  value = data.anthropic_beta_environment.example.archived_at != null
}
```